**I typed a skill's name in my terminal and got a line starting "Ran anyway in /...". Another time it said "Not run in /...". What are these telling me?**

Both lines come from Claude Code (v2.1.332 or later) reporting on a `PreSkillShellCommand` hook, which checks injected commands, the shell commands that run while a skill loads. They appear when you type a skill's name in your terminal.

`Not run in /<name>` means a hook blocked the command, for example:

```
Not run in /hook-test: echo 'rm -rf' (blocked by hook: Destructive command blocked by hook)
```

`Ran anyway in /<name>` means the hook failed or timed out and the command ran regardless. To prevent that outcome, set `onFailure: "block"` on the hook.